A block of instructions can be doing useful work that never appears in a transcript, because a mistake it stops or a result it quietly makes possible produces no visible action. Someone reading eval transcripts of a Claude-powered app sees only the actions the block triggers, so the block's benefit is easy to miss. For that reason, any proposal to cut something while iterating on the app against its eval has to predict the regressions by case. Naming only the cases that would recover is incomplete.